**I assumed timeouts don't apply once a response is streaming, yet my Java streams from Claude stop at 30 seconds. What's happening?**

That assumption doesn't hold in the Anthropic Java SDK. A `timeout` for the whole request, such as `Duration.ofSeconds(30)`, also ends any stream that lasts longer than that duration, even when data is still arriving. Look for such a value on your client builder or in the options of the request, and lengthen it if your streams need more time. A separate limit covers silence: a started stream fails after 5 minutes without data, and you change that by passing `Timeout.builder().read(Duration.ofMinutes(15)).build()` as the streaming request's `timeout`.